Google Cloud (Anthropic managed) offers the beta Retrieve a Memory Store endpoint through `claude.googleapis.com`. The call returns a memory store, which Claude Managed Agents uses as a named container for agent memories. Both the project ID and the workspace ID are segments of the URL path, and the bearer token is an access token printed by gcloud.

```bash
curl https://claude.googleapis.com/v1/projects/$ANTHROPIC_GOOGLE_CLOUD_PROJECT/locations/global/workspaces/$ANTHROPIC_GOOGLE_CLOUD_WORKSPACE_ID/invoke/v1/memory_stores/$MEMORY_STORE_ID \
    -H 'anthropic-version: 2026-10-21' \
    -H 'anthropic-beta: agent-memory-2026-07-22' \
    -H "Authorization: Bearer $(gcloud auth application-default print-access-token)"
```